**Review questions for three document types in the Engineering plugin's `documentation` skill**

The `documentation` skill in Anthropic's Engineering plugin (repository anthropics/knowledge-work-plugins) lists what each type of technical document should contain. Those lists can be turned into questions for checking a finished draft. The questions below cover a README, API documentation and a runbook.

**For a README, four questions apply.**
- Does it say what the project is and why it exists?
- Does its quick start reach a first success in less than 5 minutes?
- Does it explain configuration and usage?
- Does it include a contributing guide?

**For API documentation, there are also four.**
- Does the endpoint reference come with request/response examples?
- Are authentication and error codes covered?
- Are rate limits and pagination covered?
- Are SDK examples included?

**For a runbook, which is a step-by-step operational procedure, there are five.**
- Does it state when the runbook should be used?
- Does it list the prerequisites and the access needed?
- Is the procedure written step by step?
- Are rollback steps given?
- Is there an escalation path?

The lists differ in emphasis. The README list is the only one of the three with a time target. The API list mentions examples twice, once for requests and responses and once for SDKs. The runbook list is the longest, and it ends with rollback and escalation after the procedure itself. A "no" to any question marks an item that the skill expects and the draft lacks.